**Printing Claude's text from a session**

To print what Claude wrote in a Claude Agent SDK session, code filters twice: first for messages from the assistant, then for the text blocks inside them. Python uses `isinstance` for both checks, shown here with an open `ClaudeSDKClient` named `client`:

```python
from claude_agent_sdk import AssistantMessage, ResultMessage, TextBlock

async for message in client.receive_response():
    if isinstance(message, AssistantMessage):
        for block in message.content:
            if isinstance(block, TextBlock):
                print(block.text)
    elif isinstance(message, ResultMessage):
        print(message.subtype)
```

TypeScript tests `message.type === "assistant"`, loops over `message.message.content`, and keeps blocks where `block.type === "text"`. A value such as `success` comes from the `subtype` of the result message, which TypeScript detects with `type === "result"`.